The first entry in the response used to be the oldest day, and a language-exchange app's chart code relied on that. After switching APIs, the first entry is simply the largest, and quiet days are gone.

The legacy Usage and Cost API returned time buckets oldest first, empty ones included, each holding a `results` list with dimensions and metrics side by side. In the Usage and Cost Analytics API (beta), `data` is a list of rows ranked by `order_by`, which on the usage endpoint defaults to `total_tokens`. Each row has its own `starting_at` and `ending_at`, keeps dimensions in `group`, and keeps metrics in `usage` or `cost`, depending on the endpoint. A combination without usage or cost gets no row.

The chart should read the date from each row's `starting_at`, request `order_by=time&order=asc` for chronological order, and stop assuming that every day is present.